Whether a Claude Platform feature is available and whether it is eligible for HIPAA are separate questions. Uploading a file once and citing it by `file_id` in the Messages API or Managed Agents is a case where the answers differ. The feature is stable and offered on every model, yet it is not eligible for HIPAA. That feature is the Files API, reached at the `/v1/files` endpoint.